# How the Clinical Trial Protocol Skill Begins Its Research

The Clinical Trial Protocol skill is a Claude Code skill in Anthropic's GitHub repository `anthropics/healthcare`. It generates preliminary clinical trial protocols for medical devices or drugs. Its first step, defined in `references/01-research-protocols.md`, is titled "Research Similar Clinical Protocols and Evidence". The step gathers three kinds of material to inform protocol development: similar clinical trials, FDA guidance documents and published protocols.

Two prerequisites must be in place before this research can run. One is a file, `waypoints/intervention_metadata.json`. The other is a tool, the ClinicalTrials.gov MCP Server.

The metadata file is read first. An intervention is the product under study, and the instructions tell Claude to load seven items about it:

- the intervention name
- its type: device, drug or biologics
- a description
- the indication
- the target population
- the initial context
- the discovery clarifications

Of these items, the type decides which regulatory research follows. The device-specific research runs only if `intervention_type` is "device". That branch opens with device classification (Step 2A.1) and continues with a pathway decision (Step 2A.2), which selects the research track that fits the device's class. An intervention whose type is "drug" or "biologics" skips the device branch and has a separate research step of its own.

The skill's README limits what the output means: a generated protocol is preliminary and "does NOT constitute official FDA or IRB determination or approval."